The post-import checklist for Claude Desktop on 3P, the desktop app on a third-party inference provider, finishes what the claude.ai history import starts. Open each imported project, review and accept its instructions, and add your files back. To use a project's folder in Chat, add the folder to the project again. Paste in the memory and instructions you saved, and reconnect your connectors. On your organization's cutoff date, the last day of access to work in claude.ai, run the import once more to pick up newer chats. It won't create duplicates.